Priya runs a small translation agency and has built an assistant on the Claude API. Client glossaries live in a spreadsheet that someone pastes into prompts by hand. She already has a memory store set up, and she wants each glossary saved there as its own document.

The Claude API's Create a Memory endpoint does this. It adds a new memory, a text document at a path, to a memory store that already exists. The call is `POST /v1/memory_stores/{memory_store_id}/memories`, and the `memory_store_id` path parameter is the ID of the target store, a value beginning with `memstore_`. The endpoint is in beta, and her request carries the `agent-memory-2026-07-22` beta header.

```bash
curl https://api.anthropic.com/v1/memory_stores/$MEMORY_STORE_ID/memories \
    -H 'Content-Type: application/json' \
    -H 'anthropic-version: 2026-10-21' \
    -H 'anthropic-beta: agent-memory-2026-07-22' \
    -H "Authorization: Bearer $ANTHROPIC_API_KEY" \
    -d '{"path": "/glossaries/acme.md", "content": "invoice = Rechnung"}'
```

Here `$MEMORY_STORE_ID` holds her `memstore_...` value.